Hermoso SEO & AI Search, a plugin listed in the Claude marketplace, can submit a website's pages to three destinations, according to its listing: Google, Bing and IndexNow. Page submission is one of several tasks the listing describes for the plugin, whose stated purpose is to get a website found in search engines and named in the answers of AI assistants, working from Claude.